**A coworker can see the self-hosted material and I can't**

*Question:* My coworker reads about self-hosted Claude Managed Agents while signed in, but I get a notice about requesting access. Same company. Do I need to file a separate request?

*Answer:* Possibly not. If you are a member of a Claude Console organization that already has access to self-hosted Claude Managed Agents, sign in to the Claude Console at https://platform.claude.com, switch to that organization, and reload the page you were trying to read. Ask your coworker which organization they have selected, then pick the same one. If you don't belong to any organization with access, the way to request it is to contact your Anthropic account team.